**Q: Reading the Zoom plugin's Windows cloud recording code, I don't see a dialog anywhere. Does it just agree to recording on the user's behalf?**

Yes, it does. In the Zoom Video SDK for Windows, the recording status notification comes with an `IZoomVideoSDKRecordingConsentHandler*`, the object used to respond to a recording consent request. When that pointer is non-null, the example in Anthropic's knowledge-work-plugins repository calls `handler->accept()` to accept consent automatically:

```cpp
if (handler) {
    // Automatically accept recording consent
    // In production, you may want to prompt the user
    handler->accept();
    std::cout << "Recording consent accepted" << std::endl;
}
```

As its comment says, in production you may want to prompt the user instead. The handler also has `decline()`, and declining will leave the session.